**The filter dropdowns in build-dashboard have white text. They're styled for a dark background, correct?**

Correct. The `/build-dashboard` skill in Anthropic's Data Analyst plugin styles its filter controls in white and translucent white. Labels use `rgba(255, 255, 255, 0.7)`. Selects and date inputs get a 10% white background, a 20% white border and `--text-on-dark` text, which is `#ffffff`. The options inside a dropdown take the dark `--bg-header` background, `#1a1a2e`.

```css
.filter-group label {
    color: rgba(255, 255, 255, 0.7);
}

.filter-group select,
.filter-group input[type="date"] {
    border: 1px solid rgba(255, 255, 255, 0.2);
    background: rgba(255, 255, 255, 0.1);
    color: var(--text-on-dark);
}

.filter-group select option {
    background: var(--bg-header);
    color: var(--text-on-dark);
}
```